**Are the models behind the API different from the ones I chat with in claude.ai?**

*I've been using Claude in the browser and in Claude Code for months. If I call it from my own app, do I get some cut-down developer version?*

You get the same models. Claude Platform provides programmatic access to the Claude models that claude.ai and Claude Code use. There are two ways to build on them. The Messages API gives your code direct access to a model, and you run your own agent loop if you need one. Claude Managed Agents is a prebuilt agent harness on managed infrastructure, which runs the loop, the tools and the sandbox for you. Either route leads from your program to Claude models.